`thinking_tokens` is the usage field in a Claude Messages API response that reports how much Claude thought on a request with adaptive thinking, the mode in which Claude decides per request whether to think and for how long. Its full path is `usage.output_tokens_details.thinking_tokens`. In this example response, the field holds 163 and `output_tokens` holds 505:

```json
{
  "usage": {
    "output_tokens": 505,
    "output_tokens_details": {
      "thinking_tokens": 163
    }
  }
}
```

Tracking the field across a sample of real traffic shows what a change did to Claude's thinking.